**Q: I saw `claude_science_managed_network_allowlist_enabled` in our Claude Compliance API feed and expected a list of hostnames, but the value is just `true`. What is it telling me?**

That update tells you who manages the allowlist, not what is on it. As an entry in the `updates` array of a `ClaudeOrganizationSettingsUpdated` activity (`GET /v1/compliance/activities`), it records a change to the setting that puts the network allowlist for the standalone Claude Science desktop app under the organization's management, instead of each member managing their own. Its `current_value` and `previous_value` are boolean or null. Changes to the hostnames on the organization's list are recorded as `claude_science_network_allowlist_changed`, and that allowlist applies to members while the organization manages it.